One customer of a CAD-file validation service is happy with hosted processing, while another needs the checks to run beside drawings on its own workstations. The vendor's developer starts copying the agent's prompt and tool list to build a second version.

No copy is needed. Claude Managed Agents (beta) places the model, prompt, and tools on the agent. The environment only sets where tools and code run: a cloud environment uses an Anthropic-managed sandbox, and a self-hosted sandbox uses a worker program on infrastructure you run. The agent definition is identical for both.

The developer keeps the single agent, creates a `self_hosted` environment for the second case, and references that environment's ID in new sessions. A later prompt revision is made on the agent, not on either environment.